A help desk lead at a state agency has a laptop showing the right sign-in screen, but he wants to know that staff will really be able to work once they log in. For a managed Claude Desktop device in Claude for Government, the end-to-end test is to sign in as a test user who has a seat tier and then send a message. Each member's seat tier is listed under People, then Users, in the admin view of the web portal.

Three things should happen. Claude replies to the message. The model picker lists the models that belong to that test user. And if an administrator has set a banner on the Config page of the portal, that banner shows up in the app.